Vega assigns each layer of its cyber defense pipeline to the Claude model tier that fits it. Confirmed alerts carry the highest stakes and receive the deepest reasoning. High-volume work, such as log analysis and summarization, runs on lighter and faster tiers. CTO Eli Rozen said in the Claude customer case study that customers experience this as "speed and precision at scale," while Vega's own team feels it as the ability to keep unit economics reasonable.